**`record_decision` custom tool: inputs and result**

`record_decision` persists the final verdict in the Claude Cookbook fraud review agent on Claude Managed Agents with MongoDB Atlas. Three inputs are required: `transaction_id`, `decision` and `reasoning`. The rest are optional. Its Python input schema reads:

```python
"properties": {
    "transaction_id": {"type": "string"},
    "decision": {"type": "string", "enum": ["approve", "reject"]},
    "confidence": {"type": "number"},
    "risk_factors": {"type": "array", "items": {"type": "string"}},
    "reasoning": {"type": "string"},
    "escalated": {"type": "boolean"},
    "recommended_decision": {"type": "string", "enum": ["approve", "reject"]},
},
"required": ["transaction_id", "decision", "reasoning"],
```

After writing to MongoDB, the host-side handler answers with a dict containing `"recorded": True` and the new `decision_id`.